**Debugging a production bug and I want sign-in to redirect to `127.0.0.1`. Obviously I can't prove I own that in DNS. Am I stuck?**

You're not. A live Sign in with Claude app (the feature is in beta) accepts new redirect URIs on `localhost`, `127.0.0.1`, or `[::1]` with no domain proof, and adding one doesn't start a review.

Check the app's review state first, because one condition applies while a review is running: any redirect URI change then requires the app's homepage to be on a proven domain, which is a domain you've verified with a DNS TXT record. The local URI itself still needs no proof in that situation.